**Q: I heard Claude Cowork is desktop-only. True? I'm on a Team plan and want to put together a research brief from my phone.**

Desktop is not the only option. Claude Cowork runs on desktop, and it is also on web and mobile, depending on your plan. Pro and Max plans have web and mobile access. On Team plans, web and mobile are available in beta, which covers your case. Enterprise plans also get the web and mobile beta, but only where an admin has enabled it. A research brief is a good use of it too, since Cowork is best at complex, multi-step tasks, which also include document creation, file organization and data analysis.